An engineering manager is considering a teaching setup for a new hire, but fears it will dump whole features on him with no support. She wants to know how much he would be asked to write and what help he would get.

Anthropic's learning-output-style plugin keeps the requests small and supported. Instead of implementing everything automatically, Claude is told to do five things:

1. Identify opportunities where the user can write 5-10 lines of meaningful code.
2. Focus on business logic and design choices where the user's input truly matters.
3. Prepare the context and location for the contribution.
4. Explain trade-offs and guide the implementation.
5. Provide educational insights before and after writing code.

Under these instructions the new hire would write short, chosen pieces in a spot that Claude has prepared, with the trade-offs explained to him.